`hz-api-upgrade` is one of the agent skills in the Meta VR plugin from the Claude marketplace. Its job is to upgrade Meta VR apps to newer Horizon OS SDK versions. The skill covers migration guides, replacements for deprecated APIs and a changelog. Two situations are given for its use: updating SDK versions and fixing deprecated API warnings.